**Q: I've got a bot that needs to stay up and a report that should go out nightly. My understanding is that Ample Computer covers more than web pages and can do both. Correct?**

Correct. Ample Computer, the hosting plugin for Claude, lists scheduled jobs and servers among the things Claude can do with it. A scheduled job is a task that runs on a timer, and the plugin's listing gives a report every night and a cleanup every hour as examples, so your nightly report fits. For the bot, Claude can create a server, run commands on it and keep bots and background workers running.